`VideoSession` is the Next.js/React example for the Zoom Video SDK UI Toolkit in the Zoom plugin's `ui-toolkit/web` skill. It is a `'use client'` component that dynamically imports `@zoom/videosdk-zoom-ui-toolkit` inside `useEffect` and stores the default export in a ref. It calls `joinSession` only if `isMounted` is still true and the container exists. Cleanup sets the flag to false and calls `closeSession` inside a try/catch.

```typescript
'use client';

import { useEffect, useRef } from 'react';

export default function VideoSession({ jwt, sessionName, userName }) {
  const containerRef = useRef<HTMLDivElement>(null);
  const uitoolkitRef = useRef<any>(null);

  useEffect(() => {
    let isMounted = true;

    const init = async () => {
      const uitoolkitModule = await import('@zoom/videosdk-zoom-ui-toolkit');
      const uitoolkit = uitoolkitModule.default;
      uitoolkitRef.current = uitoolkit;

      await import('@zoom/videosdk-ui-toolkit/dist/videosdk-zoom-ui-toolkit.css');

      if (!isMounted || !containerRef.current) return;

      const config: any = {
        videoSDKJWT: jwt,
        sessionName: sessionName,
        userName: userName,
        sessionPasscode: '',
        features: ['video', 'audio', 'share', 'chat', 'users', 'settings'],
      };

      uitoolkit.joinSession(containerRef.current, config);
    };

    init();

    return () => {
      isMounted = false;
      if (uitoolkitRef.current && containerRef.current) {
        try {
          uitoolkitRef.current.closeSession(containerRef.current);
        } catch (e) {}
      }
    };
  }, [jwt, sessionName, userName]);

  return <div ref={containerRef} style={{ width: '100%', height: '100vh' }} />;
}
```